For work on a brand identity, one plugin in the Claude Marketplace names three tools: `generate_brand_identity`, `get_brand_identity` and `delete_brand_identity`. Posts get three of their own, namely `create_post`, `generate_post` and `delete_post`. These six tools appear on the listing for Notra, a plugin that says it helps teams understand how their brand appears in AI search.